**Q: My analyzer subagent only gets last round's transcripts, and it can't tell what we're optimizing in the Claude app or what's off limits. What's missing?**

Most of its briefing. In eval hill-climbing, the analyzer proposes each round's change to a Claude-powered app, and besides the previous round's train traces it needs:

- the train rows of `results.jsonl`, showing every metric's per-case score
- the train rows of `trajectory/scores.tsv`, showing how each case moved across every prior round
- the current version of the artifact being iterated on
- the scope and the off-limits list
- the metric this round targets

On round 1, that target is the stated goal, along with the guardrail metrics it must hold. Pass train rows only from both score files.